Progress updates between tool calls come back empty by default on Claude Sonnet 5.6. These are the updates that the model produces between one tool call and the next. The change is among those that can break Claude API code that ran with thinking off on Claude Sonnet 5.5 and then moved to adaptive thinking, and it raises no API error. Developers handle it by updating how their code reads responses.